Before adopting a helper for writing Claude Code plugins, an open-source maintainer named Leila has two questions: what license it carries, and whether her contributors must memorize commands to get its guidance.

The plugin-dev plugin, titled the Plugin Development Toolkit, is released under the MIT License, and its README points to the repository for details. Its seven skills load automatically when the user asks relevant questions about building plugins.

A contributor installs it with the command its README gives:

```bash
/plugin install plugin-dev@claude-code-marketplace
```

After that, ordinary questions are enough. Asking "How do I add an MCP server for database access?" brings in the mcp-integration skill with examples and patterns. Asking "Create a PreToolUse hook that validates file writes" brings in the hook-development skill with working examples and utilities.